**Reference implementations announced in SEP-2207**

SEP-2207, the Model Context Protocol (MCP) refresh token proposal created 2026-02-04, stated that reference implementations would be provided in the official MCP SDKs. It listed four items:

- TypeScript SDK: client-side `offline_access` scope handling
- Python SDK: client-side `offline_access` scope handling
- An Authorization Server example demonstrating client capability checking
- A client conformance test for easy validation of SDK implementations

The `offline_access` scope lets a client explicitly request a refresh token.